The `items` schema of an `array` property is added by the Claude PHP SDK in one case only: the elements are a nested `StructuredOutputModel`, and you have declared that type. Structured outputs models offer two ways to declare it, an attribute and a docblock.

```php
#[Constrained(itemClass: Address::class)]
public array $addresses;

/** @var Address[] */
public array $previousAddresses;
```

`Address` must implement `StructuredOutputModel`, and `Constrained` is `Anthropic\Lib\Attributes\Constrained`. Scalar arrays such as `string[]` and `int[]` get no `items` and are emitted as an unconstrained `{"type":"array"}`.